**What is the Product Tracking Skills plugin I see in the Claude marketplace?**

Product Tracking Skills is a plugin in the Claude plugin marketplace that provides an AI-powered workflow for product analytics instrumentation, which is the work of adding tracking code so that a product reports how it is used. Its stated aim is to make SaaS products data-ready. The plugin does this in three broad moves: it scans your codebase, builds a tracking plan, and generates the code that implements that plan. Its listing describes the workflow as one that takes you from zero to fully instrumented.